The `messages` argument in this structured outputs request holds one user message: the instruction "Extract invoice data from:" followed by plain invoice text. It lists no field names or types. Those live in the Pydantic model given as `output_format`, whose schema the response follows. The code uses the Anthropic Python SDK and `claude-opus-5-6`.

```python
import anthropic
from pydantic import BaseModel

class Invoice(BaseModel):
    invoice_number: str
    customer_name: str
    total_amount: float

client = anthropic.Anthropic()
invoice_text = """
Invoice #12345
Customer: Acme Corp
2 widgets at $150.00 each
Total: $500.00
"""

response = client.messages.parse(
    model="claude-opus-5-6",
    max_tokens=4096,
    output_format=Invoice,
    messages=[
        {"role": "user", "content": f"Extract invoice data from: {invoice_text}"}
    ],
)
```